**Where can I see what Claude actually accessed through the Microsoft 365 connector?**

Look in your organization's Microsoft 365 audit log, which you open through the M365 Compliance Center. Every Graph API call that the connector makes is logged there. The entries show the timestamp, the user, the operation performed, and the resource accessed. How long they are kept matches your own Microsoft 365 audit policy. In addition to those Microsoft-side records, Anthropic logs authentication events and tool execution events. One gap to know about: when sensitivity label blocking refuses content, that refusal isn't recorded as a separate event in Claude's audit logs.